Two data engineers want automated fixes on their GitHub branches only on request, but they differ on who may ask. Mei wants to be the only person who can call for help on her pull requests. Daniel is often away and wants colleagues to be able to ask.

PR Steward, the Claude Code agent that works on pull requests you open, has an option for each of them under **PR Steward** in **Settings > Code** on claude.ai.

Mei selects **Off**. PR Steward then starts on her pull requests only when she adds the `claude-pr-steward-watching` label or comments `@claude steward` herself.

Daniel selects **Only when tagged**. PR Steward then starts only when he, or a teammate with write access, adds that label or posts:

```text
@claude steward
```

Changing the option takes a connected GitHub account.